One route depends on the IAM permission `vaults.verify` on Claude Models on Google Cloud (Anthropic managed):

```
POST /v1/vaults/{vault_id}/credentials/{credential_id}/mcp_oauth_validate
```

That call checks an MCP OAuth credential that is stored in a vault. The predefined roles `roles/claude.admin` and `roles/claude.user` include `vaults.verify`. It is not one of the read-only `get` or `list` permissions, so `roles/claude.viewer` does not have it, and a caller without it receives an HTTP 403 error from Google Cloud.